**Deciding where to renew when a tunnel's certificate has lapsed**

Before running anything, work out who issued the server certificate of your Claude Enterprise MCP tunnel and which machine you are on. A certificate that you issued is yours to renew, without the setup component's steps. For one issued by the setup component, renewal happens in the cluster or on the first Docker Compose host. The third case is a host that copies its certificate from the first host, called an added host: don't renew on it. Renew on the first host if needed, and copy the result across.